The wait tool (`wait_20261101`) of the Claude Messages API, which the model calls while a running tool call has no result yet, should be declared from the first request of a conversation. Doing so keeps `tools` from changing midway. Declaring it becomes mandatory once `messages` holds a `tool_result` whose `status` is `running`, or holds a later result for that same call.

```json
{
  "tools": [
    {"type": "wait_20261101", "name": "wait"}
  ]
}
```